**After a review in the desktop app, I asked Claude to fix things. How can I tell which findings it actually handled?**

Check the updated findings list. In a host application that requests the list, such as the desktop app, `/code-review` delivers its findings through Claude Code's `ReportFindings` tool. When Claude fixes those reported findings later in the same session, it reports them a second time. Claude Code then puts one of three marks on each finding in the updated list: fixed, skipped, or no change needed. This applies to findings reported through that tool; a terminal session or a `-p` run with text or JSON output reports findings as reply text.